Priya leads security at a company that ships several C libraries. Over a weekend she worked through the Claude Cookbook tutorial "The vulnerability detection agent," published April 22, 2026, which builds a pipeline in Python on the Claude Agent SDK: threat-model the code, find memory-safety bugs, triage them and emit a report. Her manager liked the results and asked whether the team could get them without owning another pipeline.

Claude Code Security fits that request. As the April 2026 tutorial described it, Claude Code Security is the hosted version: a managed product that runs the same find-and-triage capability as the do-it-yourself Agent SDK build. "Find" means hunting for bugs in source code, and "triage" means re-verifying and re-scoring each finding in a separate pass. Priya would point the product at a repository, with authorization to assess that code, instead of maintaining her own agent.